`"type": "code_execution_20250522"` is the line to replace when upgrading Claude's code execution tool from its legacy, Python-only version. The replacement is `"type": "code_execution_20250825"`, which gives Claude Bash commands and file operations in the sandbox.

```diff
- "type": "code_execution_20250522"
+ "type": "code_execution_20250825"
```

A second step applies to applications that parse Claude API responses programmatically. Their response handling needs a review, since the API stops sending the earlier Python execution blocks and sends new response types for Bash and file operations.